Three days after subscribing is too early to claim: 7 days on an eligible plan must pass first, and the plan needs to be active and in good standing. Where the purchase happened isn't a barrier if it was Claude for iOS or Claude for Android, though the claim is then made at claude.ai using a web browser. These are the eligibility conditions for the Claude API credits included with Claude Max, Ultra, and Team plans.